Windsor.ai for Finance is a plugin for Claude, made by Windsor.ai and listed in the Claude marketplace. Its listing describes it as a way to report on payments, subscriptions and accounting from inside Claude, with the data reached through Windsor.ai. Six services are covered: Stripe, QuickBooks, PayPal, Xero, Chargebee and Braintree.